# Session log with commentary: a tutoring chat under Claude prompt caching

A language-tutoring app sends its growing conversation to the Claude Messages API. It never rewrites history, and it sets `cache_control` on the final block of every request. That block is the breakpoint, the only place where a cache entry is written. To read, the system searches backward from the breakpoint through a lookback window of up to 20 positions. All requests below arrive within the cache lifetime.

| Request | Blocks | Outcome |
| --- | --- | --- |
| A | 10 | Nothing cached yet; entry written at 10 |
| B | 15 | Hit at 10; entry written at 15 |
| C | 35 | No hit |

**Request B.** The match sits five blocks behind the breakpoint. Only what follows it, blocks 11 through 15, is processed fresh. Marking the final block succeeds here because earlier content is unchanged and the turn added fewer than 20 blocks.

**Request C.** The student submitted a worksheet as many separate blocks, and the turn added 20. The window held no entry. With no other explicit breakpoint in the request, checking simply ended.

**Request C, replayed with two breakpoints.** The app marks block 15 as well as block 35. After the first window fails, checking resumes at block 15, and this second window finds the entry from request B.

**What the team changed.** Worksheets can carry the breakpoint 20 or more blocks beyond the last write, and the lookback then misses it. The app now places a second breakpoint nearer that position from the start of a session, which lets a write build up there ahead of need.